**A reason code to handle even though it does not arrive today**

Client code for Claude Enterprise local session transcripts should include a branch that does not currently run. When a customer-managed key is revoked or otherwise unusable, the Compliance API messages endpoint answers with a 503, so no empty `content_unavailable` message describes the problem. A `provenance.reason` has nonetheless been set aside for content encrypted under such a key, and supporting it gives forward compatibility. That reserved value is `cmek_key_revoked`.